**I'm writing a parser for Claude's per-project chat analytics. Does the call return a bare array of projects?**

It returns an object. A 200 response from Get Chat Project Usage (`GET /v1/organizations/analytics/apps/chat/projects`, a beta endpoint for Claude Enterprise organizations that requires a `read:analytics` key) has two top-level fields, so your parser should read the rows from inside it.

`data` is the array of project activity rows. `next_page` is an opaque cursor, meaning a string you pass back unchanged without interpreting it. To fetch the following page, send that string in the `page` query parameter. When `next_page` is null, you have reached the end of the results and can stop looping.